**Dynamic workflows: good fits and the cost condition**

Dynamic workflows, the Claude Managed Agents (beta) feature for running many agents in phases in the background, are meant for every agent that uses other agents and for any job with many pieces. Typical cases are reviewing hundreds of documents, cross-checking many sources and repeating one step across many items. Each agent in a run uses tokens, so the session needs a budget. The amount is in cents, so this Python SDK call sets a $25 limit for a stored `agent` and environment `env`:

```python
session = client.beta.sessions.create(
    agent=agent.id, environment_id=env.id, async_tools={"type": "enabled"},
    budget={"type": "limit", "max_list_cost": {"amount": "2500", "currency": "USD"}},
)
```